**How `deploy.py` finds the agent, environment and vault**

When `deploy.py` schedules the Sentry triage agent on Claude Managed Agents, it needs the IDs of the agent, environment and vault that the `ant apply` command created. Those IDs are recorded in a file that is handled differently depending on where it lives. Each reader of anthropics/claude-quickstarts makes separate resources, so that repository ignores the file, while the quickstart recommends committing it in your own project. The file is `claude-lock.json`.